**Update Bundle Plugins honors your order only for additions**

Update Bundle Plugins uses the order of the IDs you send for one purpose: arranging newly added plugins at the end of the Bundle's list. Plugins that the Bundle already holds and that you keep remain in their existing sequence, wherever you place them in the request. Reordering is therefore not something this request can do. It belongs to the Claude Tag API, which is in beta and available only to Claude Enterprise organizations.